An amateur football league already has a Claude agent that reads fixture lists in a browser. Referee assignments live in a desktop program, so the developer copies her setup code across and wonders which constructor options survive the move.

`BetaAbstractComputerToolset20260801`, the beta computer toolset class in the Claude Python and TypeScript SDKs, takes `configs`, `confirm` (an approval callback) and `tool_configs` (`toolConfigs` in TypeScript), passed just as for the browser toolset class. What she learned about customizing a driver, handling errors, starting calls while the response streams, and running without the tool runner largely carries over, with a few differences such as the text for skipped calls.

Three things stay behind. The URL policy, the file policy and the state report are browser-only, and the computer class has none of them, so she drops those options from the desktop version.